Four platforms let a developer follow and steer a Claude Managed Agents session through events, and the status is beta on every one of them. Two have AWS or Amazon in their names: Amazon Bedrock and Claude Platform on AWS. The other two are the Claude API and Claude Models on Google Cloud (Anthropic managed). The beta header associated with this session event stream feature is `managed-agents-2026-04-01`.